A team that plans to run the Claude Managed Agents service on its own infrastructure may want to read the terms that cover the server software. Those terms can be found at https://www.anthropic.com/legal/self-hosted-managed-agents-license. The document that licenses the self-hosted Claude Managed Agents server is titled Software License Agreement: Claude Managed Agents Server.